One API key serves everything at a public library's digital desk: patrons ask a live assistant for reading suggestions, and an overnight job writes catalog descriptions for new arrivals. The dashboard shows a single average cost per task, which describes neither a patron conversation nor a catalog entry.

In Claude API cost optimization these are two traffic classes, meaning distinct workloads, and sharing a key does not merge them. A cost-per-task figure blended across classes is meaningless. The developer notes both classes while setting the audit's scope, then does the later work once per class: the cost profile, the ranking of cost levers and every validation. The library ends up with one baseline for a patron conversation and another for a catalog description, and a change to the overnight job is validated against that job.